A team that tried its instructions only on Claude Opus and now plans to run them on Claude Haiku has more testing to do, because Haiku might need more detail than what was perfect for Opus. The instructions add to a model rather than standing apart from it, so results depend on which model reads them. For this reason an Agent Skill gets tested on every model it will be used with, and a Skill meant for several models should be worded to suit them all.